The `CLAUDE_CODE_REMOTE_SLACK_*` variables describe the Slack thread or channel of a Claude Tag session running in a Claude Code self-hosted environment, which is in public beta on Team and Enterprise plans. They are `CLAUDE_CODE_REMOTE_SLACK_THREAD_URL`, `CLAUDE_CODE_REMOTE_SLACK_THREAD_TS`, and `CLAUDE_CODE_REMOTE_SLACK_CHANNEL_ID`, and each can be unset. You can read them in the wrapper script, in the `command` hook, and in what the session itself runs, such as shell commands, git hooks, and Claude Code hooks. The `spawn-runner` hook is the exception and doesn't receive them.